`client.beta.webhooks.unwrap()` in the Anthropic Python SDK verifies a Claude Managed Agents webhook's signature and rejects payloads more than about five minutes old. Retried deliveries still pass, because the `webhook-timestamp` header is refreshed on every attempt. That header consequently dates the delivery attempt. The time at which the event itself occurred is the payload's `created_at`. In Flask, pass the raw body and the untouched headers:

```python
event = client.beta.webhooks.unwrap(
    request.get_data(as_text=True),
    headers=dict(request.headers),
)
```